The `urls` list under each `audience` in the `agent_identity` settings of a self-hosted Claude Managed Agents server holds URL prefixes. They limit which MCP servers the server sends an agent identity token to, the short-lived JSON Web Token (JWT) that names an agent.

```yaml
agent_identity:
  issuer: https://agents.example.com
  key_file: /run/cma-server/agent-identity/signing-key.pem
  direct:
    audiences:
      - audience: https://mcp-gateway.example.com
        urls:
          - https://mcp-gateway.example.com
```

The limit matters because anyone holding such a token can act as the agent at its audience until the token expires. Send tokens only to MCP servers run by an operator you trust.